No payment reminder may be sent until the business owner explicitly approves it, and approval is handled batch by batch. That gate stays the same when Claude draws unpaid invoices from additional accounts-receivable sources such as Xero, Stripe or Airwallex. Anthropic's Small Business plugin states this in `v2_sources.md`, the invoice-chase skill's reference on those added sources.